Concurrent execution lets a Claude eval runner work on many test cases at once, shrinking a full pass from hours to minutes. That speed is what makes it practical to iterate on the results. The number of requests in flight should have a bound, and in Python one option is an `asyncio.Semaphore` whose size is set close to the account's rate limit.